Three to five sentences is the paragraph length asked of an Anthropic Cookbook. Alongside short paragraphs, a notebook is expected to explain things clearly and concisely, favor the active voice, define any jargon it uses, and divide its sections with headers. The cookbook-audit skill in anthropics/claude-cookbooks, which scores notebooks against a rubric, groups these expectations under the heading Writing Quality.